**Making prettier run after every edit in Claude Code**

Getting prettier to run after each edit reliably requires the formatter to run automatically, not to depend on the model deciding to run it. A line in CLAUDE.md leaves that choice to the model. For recurring behavior of this always-do-it kind, Anthropic's June 18, 2026 article "Steering Claude Code" recommended a hook, a handler that fires on a Claude Code lifecycle event, registered in `settings.json`.